**Claude in Slack Compared with the Slack Connector**

Anthropic offers two integrations between Claude and Slack. Claude in Slack puts Claude inside a Slack workspace. The Slack connector links Slack to the Claude apps. They serve different working habits.

**Where the user works.** With Claude in Slack, the user stays in Slack and has three ways to reach Claude: a private direct message with @Claude for one-on-one research, writing or analysis, the AI assistant panel, and participation in threads. With the connector, the user works in the Claude apps and Slack supplies context.

**What each adds.** Claude in Slack carries over the features the user already has in Claude, such as web search, document analysis and existing connections, so context from docs, emails and other linked tools is available inside Slack. For the connector, Anthropic names four uses:

- Meeting preparation, with briefings on recent updates and key decisions.
- Project coordination, which gathers status updates, identifies blockers and summarizes progress across channels.
- Onboarding support, in which Claude reviews channel history, shared documents and related email threads to help new team members.
- Creating documentation out of team discussions.

**Access to the connector.** An update dated January 26, 2026 made the Slack connector available for Claude Pro and Max subscribers. According to an editor's note on Anthropic's post, references to Max written before October 30, 2026 cover what are now the Max and Ultra plans.